A florist's ordering assistant keeps suggesting peonies out of season. The developer suspects the agent's saved note on seasonal stock and wants to print exactly what it says right now, without starting a conversation and asking the agent to recite it.

Claude Managed Agents memory stores (beta) can be read directly through the API. `GET /v1/memory_stores/{memory_store_id}/memories/{memory_id}` fetches one memory with its full content. The Python form is:

```python
text = client.beta.memory_stores.memories.retrieve(
    mem.id,
    memory_store_id=store.id,
).content
print(text)
```

What comes back is always the latest version, which settles what the note says today. It can't show what the note said last month. For that, the developer turns to the memory version endpoints, which return the retained history of immutable `memver_...` snapshots created at each change.